**Why two Claude organizations can't verify the same domain**

A domain can't be verified by two Claude organizations that keep separate sign-in settings. This matters when you ask Anthropic for an organization to manage Claude Desktop 3P, the deployment in which the app sends model requests to your own inference provider. Separate settings are what the new organization gets if its Primary Owner's email domain hasn't been verified by any existing organization. If you want single sign-on and verified domains shared, give the same person as Primary Owner in your request for the Enterprise Admin Console.